**If Claude Platform handles the fallback server-side, do I get separate responses for the declined try and the successful one?**

No. With server-side fallback, one response reports each attempt made for the request. A single response doesn't mean a single charge, though. Each attempt is priced at the model that ran it: the refusal, if it's billed, at the refusing model's prices, and the retry as a separate charge at the fallback model's prices.

No field says whether the refusal was billed; that depends on its category and on whether the model produced output. Server-side fallback also applies fallback credit for you, which bills the already-cached part of the conversation at the cache read price.